Months ago, Viktor routed Claude Code through a proxy for an experiment and forgot about it. Now, signed in on his Max plan, he wants to continue a local session from a browser on his second computer and finds the option unavailable.

The leftover setting is the likely cause. Claude Code Remote Control connects claude.ai/code or the Claude mobile app to a session on his machine, and it is not available when the `ANTHROPIC_BASE_URL` environment variable points at a host other than `api.anthropic.com`. An LLM gateway or a proxy like his counts as such a host.

The remedy is to unset the variable and start again from the project directory:

```bash
unset ANTHROPIC_BASE_URL
claude remote-control
```

The process then displays a URL he can use to connect from the second computer.